**Q: I've run plenty of workers on cloud VMs and normally let every process on the box share the machine's credentials. Anything different for a self-hosted Managed Agents worker?**

Yes, that habit undermines approvals. In Claude Managed Agents (beta) with async tools, the agent calls tools from scripts, and a script can act with whatever credentials its calls can use. If those calls can use a self-hosted worker's AWS or Google Cloud credentials, the script can confirm its own call.

Separate the worker's cloud identity from tool execution. Run tool calls in a place where they can't reach those credentials, and where they can't reach the cloud metadata server either. Both conditions need to hold, on AWS and on Google Cloud alike.